**My script still imports the old Claude Code SDK entrypoint and it broke after an update. Did something get pulled?**

Yes. The legacy SDK entrypoint was removed in Claude Code 2.0.25, released on October 21, 2025. That release asked developers to migrate to the `@anthropic-ai/claude-agent-sdk` package to keep receiving SDK updates. The package name follows a rename from a few weeks earlier: with version 2.0.0 on September 29, 2025, the Claude Code SDK became the Claude Agent SDK. The migration guide is at https://platform.claude.com/docs/en/agent-sdk/migration-guide. Running `claude --version` shows which Claude Code version you have installed, so you can confirm that you are on 2.0.25 or later.